**Getting an answer out of a task that has gone quiet**

A request to the Claude API passes the time the application allowed for it, and nothing has come back. One option is to leave it running, start the same task again alongside it, and return whichever result lands earlier. Any side effect of the task can then happen twice, so this is acceptable only when a repeat run does no harm. The pattern is called a hedged request, and it is one of the levers for bounding the slowest tasks.